Blocking on a response becomes awkward when the run behind it may continue for hours. An alternative to consider with Claude Fable 5, whose turns are longer by default, is a harness (the surrounding code that drives the model) that looks in on runs asynchronously, for instance by way of scheduled jobs. Some changes belong ahead of the migration itself: revisit how long the client waits before timing out, how streaming is set up, and what progress indicators users see.